The `generate-account-plan` command in the partner-built Common Room plugin has a rule for accounts where Common Room returns sparse data. Claude is to produce an abbreviated plan that covers only the sections with real data, and to omit Stakeholder Map, Engagement Analysis, Opportunities or Risks entirely if there is no data to support them. The command's reasoning is that "a short honest plan with gaps clearly noted is far more useful than a comprehensive-looking plan built on fabricated details."